**Critical-path removal**

A critical-path removal, in Claude Code, is an `rm` or `rmdir` command whose target Claude Code recognizes as a critical path, meaning a protected directory such as the filesystem root, your home directory, or your working directory. An allow rule cannot approve such a command. A `PreToolUse` hook that returns `"allow"` cannot approve it either. Both limits hold even in the permission modes that skip other prompts. How a recognized removal is handled is set by the permission mode the session is running in.